An app that posts chat messages in a Zoom meeting but never receives them can skip the event listener entirely when it uses the Windows Meeting SDK. It gets the `IMeetingChatController` from `meetingService` and sends directly:

```cpp
chatCtrl->SendChatTo(L"everyone", L"Hello");
```

The condition is that the app only sends and does not receive. The partner-built Zoom plugin's SDK guide gives this case under its pattern "Event Listeners Are Optional", noting that some features work without a call to `SetEvent()`.